**Q: I maintain an MCP SDK that only negotiates released, dated protocol versions. Is that fine for running conformance scenarios for upcoming features, as long as the test harness knows about the draft?**

No, harness support covers only half of it. SEP-2484 (created 2026-03-27) says the Model Context Protocol conformance harness and the SDK under test must both recognize the draft spec-version tag as a protocol version they can negotiate. Scenarios for proposals moving from `Accepted` to `Final` target that draft tag, which stands for the upcoming release, until the release happens and the tag becomes a dated version. The point of requiring both sides to accept it is to make sure the proposal's new requirements really get exercised during the run, so your SDK needs to negotiate the draft tag too.